**`completed` and `failed`: the two ending values of `status`**

`completed` and `failed` are the values of `status` that close a tool call in a Claude API `tool_result` block. `completed` says that the call has ended, and a block with neither `status` nor `is_error` says the same thing. `failed` says that the call has ended with an error. The only other value is `running`, which keeps the call open, so the field has three values in total.

```json
{
  "type": "tool_result",
  "tool_use_id": "toolu_01",
  "content": "227 passed, 1 failed: test_login",
  "status": "completed"
}
```